**I use Manual mode in the Claude tab of Claude Desktop. If the provider's review dislikes a shell command, do I get a prompt to approve it anyway?**

No. When the inference provider's review flags a shell command, the command doesn't run, and Claude doesn't ask you about it. This applies to Claude tab sessions in Manual mode in Claude Desktop 19.39161.1 or later, including deployments on Amazon Bedrock Mantle, and no Claude Desktop setting turns the review off.

A command that receives no verdict is handled differently: your organization's `builtinToolPolicy` decides. On earlier models (the Claude 3 models including 3.5 and 3.7, Claude Opus 4 and 4.1, and Claude Sonnet 4 and 4.5), the main conversation doesn't request the review, so `builtinToolPolicy` decides on every command.